**I've been uploading expression tables to Claude for a while and now want it to query research databases too. What's the mechanism, and are there any catches?**

The mechanism is connectors, which give Claude access to research databases during a genomic analysis. You have two routes: browse the tools from trusted partners, which are built for Model Context Protocol, or add custom connectors of your own. The catch is availability, since some connectors work only with Claude for Desktop. Connectors are optional for this kind of work and sit alongside your uploaded CSV or TSV files. PubMed is one example of a database that Claude can be connected to for literature searches.